**Decision guide: choosing who can reach Claude through the iMessage plugin**

The iMessage plugin for Claude Code on macOS comes with built-in access control, and the user decides who may reach the assistant. Pairing, allowlists and policy are all managed with the `/imessage:access` command. The situations below map to the options the plugin provides.

**Only you should be able to talk to Claude.** Restrict access to self-chat only.

**You already know which people should have access.** Allowlist them, which means naming specific contacts by phone number or Apple ID. Adding one contact and setting the access mode to allowlist look like this, with an example number:

```
/imessage:access allow +15551234567
/imessage:access policy allowlist
```

**You want to approve people with a code.** Use code-based pairing. Keep the time limit in mind: a pairing code expires after one hour.

**Claude will take part in a group chat.** Group chats are supported. Configure mention patterns so that Claude replies only when someone addresses it.

**The setup will run with nobody watching it.** Use static mode, which is meant for unattended operation and locks down access at boot.

One more of the plugin's security measures concerns files: its file sending blocks config directory paths. The plugin's listing counts this, the one-hour code expiry and static mode among the features behind its statement that security is a core design principle.